Reusing a small output cap from everyday chat turns can truncate a server-written summary, leaving the Claude API to return no block at all. Allow at least 16,000 tokens. Streamed requests at the highest effort levels call for more: use 64,000 when effort is `xhigh`, and go up to the model's output limit when effort is `max`. The parameter to set is `max_tokens` on the on-demand compaction request, part of beta `compact-2026-09-04`.